**Zoom Phone deprecation timeline for call logs, 2026**

The Zoom plugin is a partner-built Claude plugin for planning, building and debugging Zoom integrations, kept in the anthropics/knowledge-work-plugins repository on GitHub. Its phone skill carries a reference file named `deprecations-and-migrations.md`. That file collects four things about Zoom Phone: a deprecation timeline, a migration map for API endpoints, a migration map for webhooks, and a compatibility strategy. The plugin says that it extracted the timeline from the docs. The dates fall in three months of 2026.

**April 2026.** This is the full deprecation date of the legacy Call Logs API (v1). The plugin's API migration map gives a replacement for each call log endpoint. A request that lists logs with `GET /phone/call_logs` moves to `GET /phone/call_history`. A request for one log with `GET /phone/call_logs/{callLogId}` moves to `GET /phone/call_history/{call_history_uuid}`, so the path parameter changes along with the path.

**May 2026.** One month later comes the full deprecation date of the legacy Call Log webhooks (v1), the event notifications about call logs.

**November 2026.** Two legacy array fields share this deprecation date: the `call_log` array and the `call_path` array.

The order of the dates is API first, webhooks second and array fields last. Seven months separate the April date for the v1 Call Logs API from the November date for the two arrays, and six months separate the May webhook date from it.